An equity analyst gets a spreadsheet of results an hour before a meeting, and her boss asks where one revenue figure came from. In Kepler Finance, the research platform from the startup Kepler, one click answers that. Anthropic's April 30, 2026 article lays out the sequence. Claude interprets the analyst's question against the entire corpus of indexed documents and reconciles differences in terminology across companies and time periods. Kepler's retrieval layer then pulls figures from verified SEC filings, computes the result, and assembles the results into the desk's Excel template. From there, a single click traces each number back to its exact line item, highlighted in the original document. The division is deliberate: Claude does the interpretation, while Kepler's infrastructure retrieves and computes.